The ChEMBL connector for Claude provides six primary tool calls, each reaching a different facet of EMBL-EBI's ChEMBL drug discovery database. `compound_search` finds molecules, `target_search` queries biological targets, and `get_bioactivity` retrieves quantitative activity measurements. `get_mechanism` returns mechanism of action data for approved drugs, `drug_search` finds approved drugs and clinical candidates by therapeutic indication, and `get_admet` supplies calculated molecular properties for judging drug-likeness.